**How do the Go, Java, Rust and PHP SDKs express an explicit null for `multiagent` on an agent update?**

Each has its own form. In Claude Managed Agents (beta), sending `"multiagent": null` in an update clears the agent's whole `multiagent` block, the configuration that lets it hand work to other agents. Skipping the field would preserve the block instead.

Go:

```go
Multiagent: param.NullStruct[anthropic.BetaManagedAgentsMultiagentParamsUnion]()
```

Java:

```java
.multiagent(Optional.empty())
```

Rust:

```rust
.multiagent(Nullable::Null)
```

PHP, which passes the null through the request options:

```php
requestOptions: ['extraBodyParams' => ['multiagent' => null]]
```

All four clear the block as a whole. To reset just one setting to its default, set that setting to `null` inside the block.